**Does the session title count as the prompt?**

*I put my request in the `title` when creating a Claude Managed Agents session. Is that how the agent hears it, or is there a proper way to talk to it?*

The request travels as an event. Events are the messages exchanged between your application and the agent in Claude Managed Agents (beta), and a user turn has the type `user.message`, with a `content` list holding a text block. In Python, given an `Anthropic()` client and a created `session`:

```python
client.beta.sessions.events.send(
    session.id,
    events=[
        {
            "type": "user.message",
            "content": [
                {"type": "text", "text": "Sort the words in notes.txt alphabetically"},
            ],
        },
    ],
)
```

Make this call after opening the session's event stream.